**Code review: a retry wrapper for the Claude Messages API**

A pull request adds this Python helper around raw HTTP calls to the Claude Messages API. Here `send` is the author's own function, which performs the request and returns the response.

```python
import time

def call_with_retry(send):
    while True:
        resp = send()
        if resp.status_code in (429, 500):
            time.sleep(5)
            continue
        return resp
```

**The loop can run against a spend cap indefinitely.** A 429 is also what an organization gets on reaching the monthly spend cap of its usage tier, and retries fail until access resumes. On the Messages API, check the error body first and stop:

```python
details = resp.json()["error"].get("details") or {}
if details.get("error_code") == "enforced_spend_limit_reached":
    return resp
```

**The fixed five-second sleep ignores the server's guidance.** On a 429, `retry-after` holds the number of seconds to wait. Read it defensively, because the spend-cap 429 omits that header entirely.

**Nothing is recorded for diagnosis.** Log the `anthropic-ratelimit-*-limit` headers, which show your limits, and the `anthropic-ratelimit-*-remaining` headers, which show the quota left.

**A 500 needs different handling.** That status (`api_error`) points to a temporary Anthropic service issue or a bug in API processing. It should be retried with exponential backoff, where each wait is longer than the last, in place of a constant delay. Bound the number of attempts, and have the final error message direct the operator to status.anthropic.com for persistent failures.